A controls engineer at a food packaging plant looks after a shop-floor system whose maker offers no ready link for AI tools. She wants Claude to work with its data and is unsure which way in to try first.

The custom-connector skill in the Claude for Manufacturing plugin addresses this case. It gets the plugin talking to a manufacturing system that has no vendor MCP, that is, no Model Context Protocol connection from the system's maker. The skill works down a seven-tier access ladder in order. The first four tiers are:

1. vendor MCP
2. community MCP
3. a scoped API wrapper
4. a read-only database view

Three more tiers follow. With no vendor MCP for her system, a community MCP comes next, ahead of an API wrapper or database view. Where a system has no connector at all, the plugin runs on scheduled file exports.